A newly hired office manager at an architecture firm needs the name of the vendor who serviced the plotters last spring. She cannot tell whether it was mentioned in an email, a chat thread, a shared document or the internal wiki, and opening each app in turn is eating her morning.

Enterprise Search, a plugin in the Claude marketplace, is meant for this kind of hunt. It searches across all of a company's tools in one place, so a person can find something in email, chat, documents or wikis without switching between apps. She does not have to guess where the vendor was mentioned before she starts. She runs the plugin's `/search` command, which queries all connected sources at once, with her question:

```
/search who serviced the plotters last spring
```